**Keeping the same container across turns with Agent Skills**

*Turn one has the Excel Skill build a dataset. For turn two I want to ask questions about that same data. What do I pass so that Claude works in the same environment?*

Add the first response's container ID to the `container` parameter of the next Messages API request, next to the Skills list. Include the code execution tool again as well. In Python, with `response1` as the first response and `messages` as the conversation including your new question:

```python
response2 = client.messages.create(
    model="claude-opus-5-6",
    max_tokens=4096,
    container={
        "id": response1.container.id,
        "skills": [{"type": "anthropic", "skill_id": "xlsx", "version": "latest"}],
    },
    messages=messages,
    tools=[{"type": "code_execution_20250825", "name": "code_execution"}],
)
```

The `id` key is what selects the existing container, the environment where the Skill's code ran.